**Q: So I keep pointers to my video container and share render in a Zoom Windows Meeting SDK Custom UI app. What happens to them when the meeting ends, and is there something I'm supposed to do?**

The SDK can destroy containers on its own, for example when a meeting ends, and it reports this through the `ICustomizedUIMgrEvent` interface. Its callbacks are `onVideoContainerDestroyed(ICustomizedVideoContainer* pContainer)`, `onShareRenderDestroyed(ICustomizedShareRender* pRender)` and `onImmersiveContainerDestroyed()`.

The Windows Meeting SDK guide in the partner-built Zoom plugin for Claude is emphatic about your part: "You MUST null out your pointers in these callbacks to avoid dangling references". A dangling reference is a pointer that still holds the address of an object that has been destroyed. When one of these callbacks fires, set your stored pointer to the destroyed object to null.